# Admin's Log: Waiting for EFS Access

An Organization Admin kept these notes while preparing a company to offer Enterprise Frontier Safeguards (EFS) to customers on Claude Platform.

**Monday, morning.** The Verification Portal sent me on to the Claude Console. I selected the organization that carries customer traffic and opened Programs (platform.claude.com/settings/programs). No **Configure** button on **Enterprise Frontier Safeguards** yet.

**Monday, a few minutes later.** Reloaded the page and **Configure** is there. Its presence is the signal that this organization has access to EFS.

**Monday, midday.** A colleague reminded me that this organization once had EFS just for our own use. That history means our Anthropic account team has to confirm we can offer EFS to customers before I continue, so I wrote to them. A company lacking an account team would go to the Anthropic sales team.

**Monday, afternoon.** We want a customer-managed key, which is optional. On the Data retention page I selected **Organization** and looked for **Encryption keys**. Nothing so far. Key access can lag by a day, and until the entry shows up I'm neither registering the key nor creating the workspace. The same wait would apply to a customer's key.

**Tuesday, morning.** The account team confirmed. **Encryption keys** has also appeared. Had it still been missing after a day, my next move was the account team or a support request.

**Tuesday, afternoon.** Time to connect our bucket. The Console route is Data retention, **Organization** selected at the top, then **Connect storage** under **Storage destinations**. The alternative is the Admin API steps for customer-owned storage. Either way part of the work happens in our cloud account, so I booked time with the cloud team and chose the Console.